Seven tools in the GoDaddy plugin for Claude begin with `create_store_`:

- `create_store_collection`
- `create_store_location`
- `create_store_product`
- `create_store_products`
- `create_store_variant`
- `create_store_variants`
- `create_store_variant_price`

They are the plugin's tools for creating store items. Products and variants each appear in a singular and a plural form, while collection, location and variant price each appear once. The plugin's listing says existing customers can manage an existing storefront.